**Creating, updating and reading Slack canvases with Claude**

Creating a canvas, updating one and reading one are the three canvas operations that Claude has tools for in Slack. Creation corresponds to `slack_create_canvas`, updating to `slack_update_canvas`, and reading to `slack_read_canvas`. This group of three accounts for all the canvas tools out of the 11 tools listed for the Slack connector for Claude in the Claude marketplace on claude.com.